**Dozens of tools across a handful of MCP servers. Must Claude see all of them on every query?**

No. For a tool set that large, consider enabling `defer_loading` together with the Tool search tool, so that only relevant tools are surfaced for each query. In the MCP connector (a Messages API beta), you can set it per server. Each server has an `mcp_toolset` entry in `tools`, and the flag goes in that entry's `default_config`:

```json
{
  "tools": [
    {"type": "mcp_toolset", "mcp_server_name": "mcp-server-1"},
    {
      "type": "mcp_toolset",
      "mcp_server_name": "mcp-server-2",
      "default_config": {"defer_loading": true}
    }
  ]
}
```

Here only `mcp-server-2` has the setting turned on, while `mcp-server-1` has a plain toolset. The snippet shows just the MCP toolset entries, and `defer_loading` is meant to be used alongside the Tool search tool.